`network_mode: "service:mcp-proxy"` is the Compose setting that makes `localhost:8080` in the `cloudflared` container reach the tunnel's proxy. It appears in the MCP tunnels quickstart for Claude Platform; the feature is in research preview and connects Claude to a private MCP server. The `cloudflared` service uses the `cloudflare/cloudflared` image, runs `tunnel --no-autoupdate run --url http://localhost:8080`, and takes `TUNNEL_TOKEN`, the tunnel's token from the Claude Console, from the environment.

```yaml
  cloudflared:
    image: cloudflare/cloudflared@sha256:0e56c13c7058fcef9c4f0e7d83372f82330548dbf8f8b366f3d8b506526d93b2
    command: tunnel --no-autoupdate run --url http://localhost:8080
    environment:
      - TUNNEL_TOKEN
    network_mode: "service:mcp-proxy"
    restart: unless-stopped
```